# How a pod on Azure Kubernetes Service authenticates to the Claude API through Microsoft Entra

Workload Identity Federation lets a workload present a token from its own identity provider and receive a short-lived Anthropic access token in return. For a workload running in an Azure Kubernetes Service (AKS) pod, the route that goes through Microsoft Entra ID is called Entra Workload Identity. It links, or federates, a Kubernetes service account with a user-assigned managed identity.

The chain begins with Kubernetes, which projects a service account token into the pod as a file. The environment variable `AZURE_FEDERATED_TOKEN_FILE` holds its path. The signer of this token is the AKS cluster's own OpenID Connect (OIDC) issuer, which means Entra did not issue it.

Reaching Claude on the Entra route therefore takes two hops:

1. The pod redeems the projected token at `https://login.microsoftonline.com/<TENANT_ID>/oauth2/v2.0/token`, using a federated `client_credentials` grant. Entra answers with an Entra-issued access token.
2. The pod gives that Entra token to the Anthropic SDK as the identity token.

Anthropic's federation rule, the set of claims that a token must match, is evaluated against the Entra token from the first hop. It never sees the projected file. That token has the same claim shape as one fetched by a managed identity on a VM. In a v2.0 token, `sub` and `oid` hold the managed identity's object ID, `aud` holds the client ID of the app registration representing the Claude API audience, `tid` holds the tenant ID, and `azp` holds the managed identity's client ID, the same value as `AZURE_CLIENT_ID`.

The lifetime differs between the two paths. By default, a `client_credentials` token gets a random window of 60 to 90 minutes between `iat` and `exp`, whereas managed identity tokens run up to 24 hours.